**Get Session Thread: is the thread ID enough on its own?**

*Fetching a Managed Agents thread from the Claude API. I've got the thread ID. Can I skip the session ID?*

No, this endpoint needs both. The beta Get Session Thread call, which retrieves one execution thread from a Managed Agents session, has two path parameters: `session_id` and `thread_id`. Each is a string, and each fills a slot in the URL:

```
GET /v1/sessions/{session_id}/threads/{thread_id}
```

With the sample IDs from the reference response, the path would read:

```
/v1/sessions/sesn_011CZkZAtmR3yMPDzynEDxu7/threads/sthr_011CZkZVWa6oJjw1rgXZpnBt
```

The session ID comes first, after `/v1/sessions/`, and the thread ID goes last, after `/threads/`. If your application stores thread IDs for later lookup, store the session ID beside each one.